`allowedMcpServers` in Claude Code was changed in version 2.1.259 to govern only the MCP servers that users add. This has a consequence on upgrade: a literal `managed-mcp.json` server that the allowlist used to filter out now loads. To keep such a server off, use `deniedMcpServers`.